**Q: For `computer_toolset_20260801`, should I add the per-model tool use system prompt tokens on top of the ~4,500 figure?**

No, that would count them twice. The overhead for declaring Claude's computer use toolset `computer_toolset_20260801` with its default members already covers two things: the definitions of the member tools, and the tool use system prompt, which is the special prompt the Claude API includes automatically when a request has tools.

The round number is about 4,500 input tokens per request. More precisely, it is about 4,590 on Claude Sonnet 5 and about 4,520 on the other supported models. These values assume the default members and leave out what accumulates during a run, such as screenshots and tool results. The response's `usage` gives the exact count for any request.